The summary table in Anthropic's April 10, 2026 post on multi-agent coordination patterns pairs situations with patterns. Generator-Verifier, where one agent produces output and another accepts or rejects it, is matched to quality-critical output with explicit evaluation criteria. Orchestrator-Subagent, where a coordinator dispatches short, focused work, is matched to clear task decomposition with bounded subtasks. Agent Teams, whose workers keep context over sustained work, is matched to a parallel workload of independent, long-running subtasks.